# Troubleshooting: one conversation always fails while new ones work

**Applies to:** Claude Desktop on third-party (3P) connected through an LLM gateway.

**Symptom.** A user has one conversation in which each message ends in an error, yet any conversation started fresh behaves normally. From Claude Desktop 18.19841.1 onward, the error text can close with this hint:

`If other sessions work and this one keeps failing, start a new session.`

In Code, selecting **View details** on the error card reveals the error's wording. Ask the user for that text before you open any logs.

**What to suspect.** Requests in an ongoing conversation can carry thinking blocks from earlier turns. The provider can refuse such a request with an error about a thinking block, and the gateway may change that error on its way back to the app.

**Diagnosis.**

1. Search the gateway's logs for a failed request that includes earlier thinking blocks, and read what the provider sent back for it.
2. Check whether the provider's message reports a thinking block as `bound to a different conversation`, or reports that a thinking block's signature is invalid.
3. If it reports either one, put that response beside the response your gateway returned for the same request.
4. Compare two things: the status code and the error body. A mismatch in either one means you should check the gateway against the requirements for preserved thinking.

**Resolution.** Change the gateway so that it passes the provider's error along unchanged. The affected conversation can then be used again: the next message that the user sends in that same conversation goes through.